Phrases like "run SOSA audit", "check compliance", "show trust scores" and "SOSA report" are among the requests that one Claude Code skill is written to answer. SOSA here means Supervised, Orchestrated, Secured, Agents. The skill covers governance audits, compliance checks and reports produced on demand, when a user asks for them. It is named sosa-governor, and it comes included in the Sosa Governor plugin from the Claude marketplace.